Cache writes at $2.50 USD per million tokens and cache reads at $0.20 USD per million tokens are the rates behind Anthropic's triage-job costs, such as $0.42 USD for the 20-issue run and $1.09 USD for the long run. Token counts came from the usage fields of the responses, and three runs were averaged per setting. Since cache read pricing varies from model to model, the rates should be read as list prices for the model used in this context lifecycle measurement, Claude Sonnet 5.